# Worked example: four turns through the Claude Code prompt cache

This example follows one Claude Code session and tracks what the API can read from its prompt cache. The cache matches the beginning of a request, known as the prefix, against content processed recently.

**Turn 1.** You ask Claude Code to explain a function. The request holds the system prompt (core instructions and tool definitions), the project context (CLAUDE.md, auto memory, unscoped rules) and your question.

**Turn 2.** You ask a follow-up. This is a new API request, and since the model retains nothing between requests, the request contains the same system prompt and project context, every prior message and tool result, and the follow-up. All of the first request now serves as the prefix and is read from cache. Only the latest exchange is processed.

**Turn 3.** You ask for an edit. The conversation layer grows again, as it does on every turn. Adding to that layer leaves the system prompt and the project context cached.

**Turn 4.** The set of loaded tool definitions has changed, which is the common trigger for a change in the system prompt layer. Your earlier messages are word for word the same, yet none of them hit the cache. They now follow a different prefix, so the entire request is reprocessed and written to the cache.

Turn 4 shows that the match is exact and positional. A difference anywhere in the prefix recomputes all content after it, and there is no per-file or per-segment cache that could rescue the unchanged parts.

The middle layer did not change in this session. Project context commonly changes when a session starts, or after `/clear` or `/compact`. These are the usual triggers for each layer, not a complete list.